`permission_policy: { type: 'auto' }` on a Claude Managed Agents tool has the server evaluate each call, and two of the outcomes look very different to the client. If the server reaches no determination, the call can evaluate to `ask`: the tool-use event carries `evaluated_permission === 'ask'`, and the call waits until the client sends a `user.tool_confirmation` event. If the server denies the call, the event carries `evaluated_permission === 'deny'` and nothing waits. The agent receives an error tool result, and the session continues running without any reply from the client.